account-signals is a skill in the Deepline plugin, which is listed in the Claude marketplace. It tracks account signals across a watchlist of companies. Deepline's listing names five uses for it: hiring trends, funding rounds, company news, industry trends and a daily Slack digest.